**Why prompt tuning waits until the model is frozen**

A cost-reduction search for a Claude-powered app uses an eval to find a cheaper configuration at equal or better quality, typically during a migration from an older model and prompt. The search works its levers in a fixed order. It first walks the model × effort grid, where each cell is one model tier paired with one effort level, and freezes a model. Prompt hillclimbing, the loop of editing a prompt and re-scoring it, comes afterward as Step 3.

The ordering follows from how poorly prompt improvements travel between models. Measured gains of +30 points on one model family and +15 points on another were each specific to the model they were tuned on. In a further case, a newer model had a failure mode that no prompt change could address. A team that climbs the prompt first and then swaps models has wasted the climb.

Freezing the model does not guarantee that prompt work will lower the bill. An audit can list the defects in a prompt, but the price of those defects is known only after measuring. The search should therefore treat "the prompt is where the money goes" as a hypothesis to test.

Tuning on a frozen model also leaves one dependency open. The winning prompt is picked at whatever effort point was in use during the climb, and the direct interaction between prompt and effort has not been measured. A prompt that works with rich thinking may fail to hold when effort drops. The last tuning step, a joint confirm of model, prompt and effort together, exists as insurance against that.